**Exam problem with model answer: evolving an agent in Claude Managed Agents**

**Problem.** A support team has one agent, the persistent configuration that its Claude Managed Agents sessions refer to by ID. Staff edit it by hand. This quarter they want to (a) rewrite the system prompt, (b) record the owning team on the agent, (c) add an advisor and two subagents. A developer proposes having the application build a fresh agent with the newest settings on each run. State which fields change, evaluate the proposal, and recommend a delivery method.

**Model answer.**

*Fields.* The new prompt goes in `system`, an optional string. The owning team fits `metadata`, an optional object that accepts arbitrary key-value pairs; a prose explanation of the agent's purpose would go in the optional `description` string. The required, human-readable `name` can stay as it is. The advisor and the subagents are both set in the optional `multiagent` object, which is also where dynamic workflows are configured.

*Proposal.* It should be rejected. Agents are versioned resources with the lifecycle "create once, run many, update in place". Treating one as a per-run parameter and recreating it each time defeats the versioning model. All three changes are updates to the agent that already exists.

*Delivery.* People maintain this definition, so it should be a version-controlled file synced with `ant apply`, a command of the `ant` CLI. The command handles environments (container templates) defined as files as well, and it works both by hand and from CI. The SDK's `agents.create()` is the in-code equivalent and would be the right choice if the team needed to provision agents programmatically, which this scenario does not require.